**I assumed putting a prompt in the cache was free and only reads were billed. Is that wrong for Claude Sonnet 5?**

Yes, writes are billed, and at more than the normal input rate. Claude Sonnet 5 has a base input price of $2 per million tokens (MTok), and its prompt caching prices are:

| Operation | Price |
| :-- | :-- |
| 5-minute cache write | $2.50 / MTok |
| 1-hour cache write | $4 / MTok |
| Cache read | $0.20 / MTok |

The saving comes from reads, which cost 10% of this model's base input price. For example, writing 100,000 tokens to the 5-minute cache costs $0.25, and reading them costs $0.02, against $0.20 as ordinary input. Other Claude models use different read rates.